**`task_budget` is the first suspect for new refusals**

`task_budget` sets an advisory token total for Claude's agentic loop in the Messages API (beta header `task-budgets-2026-03-13`). If unexpected refusals or premature stops show up after it has been set, raise the budget before investigating any other parameter. The reason for this order is that supported models, Claude Opus 5.6 among them, might decline or wrap up early when the allowance is clearly too small for the requested work, so a larger `total` tests that explanation directly.